To call Claude Models on Google Cloud (Google managed) from an Anthropic SDK, a project first installs the package that provides the client for it. A C# project runs `dotnet add package Anthropic.Vertex`. For TypeScript, the command is `npm install @anthropic-ai/vertex-sdk`. Python developers add the `vertex` extra to the `anthropic` package by running `pip install -U "anthropic[vertex]"`.